An open source maintainer spends her mornings copying pull request diffs and bug details from GitHub into chat. She would like Claude Code to read and act on them directly.

GitHub's remote MCP (Model Context Protocol) server connects the two, and it authenticates with a personal access token sent as a header. In her GitHub token settings she generates a fine-grained token with access to the repositories Claude should work with, then runs:

```bash
claude mcp add --transport http github https://api.githubcopilot.com/mcp/ \
  --header "Authorization: Bearer YOUR_GITHUB_PAT"
```

She replaces `YOUR_GITHUB_PAT` with her token. The command doesn't validate credentials, so she runs `/mcp` and looks for a checkmark on the server's row. After that she can ask "Review PR #456 and suggest improvements", "Create a new issue for the bug we just found", or "Show me all open PRs assigned to me".